Priya maintains an internal tool for a publishing house. Her database has a column full of file IDs that look like `file_011CNha8iCJcU1wXNR6q4V8w`, but nobody recorded which manuscript each ID stands for. An editor asks her what one particular ID refers to, and Priya wants to ask about just that one file.

The Claude API's Files API has an endpoint for this: Get File Metadata. It is an HTTP GET request to `/v1/files/{file_id}`, and it returns the metadata of a single file, meaning descriptive details such as the filename and size. Priya puts the ID from her database in place of `{file_id}`:

```bash
curl https://api.anthropic.com/v1/files/file_011CNha8iCJcU1wXNR6q4V8w \
    -H 'anthropic-version: 2026-10-21' \
    -H "Authorization: Bearer $ANTHROPIC_API_KEY"
```

The response is a `FileMetadata` object for that one file, so she can read the `filename` field and answer the editor.